**`stop_sequences` with a sentinel in Anthropic's Python SDK**

The `stop_sequences` argument of `client.messages.create` in Anthropic's Python SDK takes a list of strings that halt generation when they appear. To use one as a sentinel, meaning a marker for early exit, the system prompt must also tell the model when to emit it. Here `MODEL` holds the model name and `record` holds the claim text:

```python
import anthropic

client = anthropic.Anthropic()

r = client.messages.create(
    model=MODEL,
    max_tokens=4096,
    stop_sequences=["<CANNOT_REVIEW>"],
    system=(
        "If the claim record is malformed or unparseable, emit the literal "
        "token <CANNOT_REVIEW> immediately and stop."
    ),
    messages=[{"role": "user", "content": record}],
)
```